A figure of 85.7% on IMO is what Anthropic's math-olympiad skill (repository anthropics/claude-plugins-official) credits to refining each attempt instead of solving in one shot. In its second step, between 8 and 12 parallel agents each loop through solving, self-improving, self-verifying and correcting. The loop ends after two clean self-verification passes, at the 5-round limit, or once the approach proves fundamentally wrong, and a failure or timeout earns one retry. The skill's name for this per-attempt refinement is the Yang-Huang structure.